**New to this. Could someone show a full response file for a Safety Case where we confirmed a violation?**

Here is one for Enterprise Frontier Safeguards (beta), where a response file reports your team's findings on a Safety Case, the set of messages that Anthropic asked you to investigate:

```json
{
  "schema_version": 1,
  "case_id": "rvc_01Hq3Zt8KpWv5NcR2yLbXs7D",
  "submitted_at": "2026-11-25T16:02:10Z",
  "determination": "violation",
  "policy_categories": ["cyber"],
  "verdicts": [
    {
      "item_id": "msg_01XFDUDYJgAACzvnptvVoYEL",
      "determination": "violation",
      "policy_category": "cyber"
    }
  ]
}
```

The top-level `determination` judges the entire case, and `policy_categories` names the confirmed category, `cyber`. The optional `verdicts` list adds a separate judgment on one message. On Amazon S3, save it as `review-responses/rvc_01Hq3Zt8KpWv5NcR2yLbXs7D.json`, so that the file name matches `case_id`.